An engineering director at a design agency is happy for Claude to work alongside the team's issue tracker, but some of the actions that the integration gives Claude don't suit the team's process. So far she has asked developers to tell Claude not to use them, and people forget.

The integration is a claude.ai connector, which links Claude to an external tool such as GitHub, Slack or Linear. To block a claude.ai connector's tools in Claude Desktop's local and SSH sessions, an administrator uses the organization's connector tool controls. Local sessions run on the developer's machine, and SSH sessions run Claude Code on a remote machine with Desktop as the interface.

She should ask her administrator to block the tools there. Which settings govern connectors depends on the kind of session, so the administrator should check other session types separately instead of assuming the same control covers them.